**`compact-2026-01-12` and `task-budgets-2026-03-13`**

These are the two Messages API betas enabled by the agentic search harness in the June 25, 2026 Claude Cookbook notebook. `compact-2026-01-12` covers server-side compaction, in which the API summarizes a long history so the agent can continue from the summary. `task-budgets-2026-03-13` covers task budgets, a token total for the task. The Python harness lists them together:

```python
BETAS = [
    "compact-2026-01-12",
    "task-budgets-2026-03-13",
]
```